The clinical-trial-protocol skill in anthropics/healthcare has the protocol state that its sample size is powered for the primary efficacy endpoint only. The protocol also acknowledges that the study is not formally powered for multiple comparisons across all secondary endpoints. If power is limited, analyses of secondary endpoints may be considered exploratory and hypothesis-generating. These statements form the paragraph on power for secondary endpoints in Section 9.2.